**Undoing file changes from an agent session in Python**

An agent session can leave unwanted modifications in files, or a developer may want to go back and try a different approach. The Python Claude Agent SDK addressed both cases in release 0.1.15 by making it possible to return changed files to a specific checkpoint. The revert is performed by `rewind_files(user_message_id)`, available on `ClaudeSDKClient` and on `Query`. The option that enables the feature in `ClaudeAgentOptions` is `enable_file_checkpointing`.

```python
options = ClaudeAgentOptions(enable_file_checkpointing=True)
```